After loading her company's entities into a new tracker, a legal operations manager wants a quick picture of how much was captured and how much needs attention. The entity-compliance skill in the corporate-legal plugin (anthropics/claude-for-legal) has Claude show that picture right after it generates the tracker file. The summary counts entities, jurisdictions and tracked filings, then splits the filings by status:

```
Entity compliance tracker initialized.

Entities: [N]
Total jurisdictions: [N]
Filings tracked: [N]

Status summary:
  ✅ Current:   [N]
  ⏰ Due soon:  [N] (next 90 days)
  🔴 Overdue:   [N]
  ❓ Unknown:   [N] (confirm with registered agent)

Run /corporate-legal:entity-compliance --report to see what's due.
```

Due soon means the next 90 days. Unknown filings are to be confirmed with the registered agent, such as CT Corp or National Registered Agents. The closing line sends her to the report command for the individual deadlines.